**Q: What's the actual harm if I keep returning JSON-RPC errors when tool arguments fail validation in my MCP server? The call fails either way.**

What happens after the failure differs. SEP-1303, a Final proposal for the Model Context Protocol (MCP) created 2025-08-05, describes the chain of events when a validation error comes back as a Protocol Error, meaning a standard JSON-RPC error. The model never receives the explanation for the rejection, so it makes the same mistake again. The task then fails, although the model was capable of correcting itself with proper feedback. Finally the frustrated user has to intervene by hand.

The proposal's remedy is a Tool Execution Error, a tool result with `isError: true`, which the model does see. Check the current MCP specification for authoritative requirements, since the SEP is a historical record.